Reaching Claude Managed Agents from claude.ai in a browser requires a network endpoint, since the browser cannot launch a process on the user's machine; the local stdio route therefore serves just Claude Desktop and Claude Code. A public URL leaves a bearer token as the gate. An incorrect token gets a bare 401, the comparison runs in constant time, and the value never goes into logs. Operators are told to rotate it as they would an API key and never to deploy without TLS. These rules describe the HTTP transport of the TypeScript MCP server quickstart in anthropics/claude-quickstarts.